**Respond automatically** is a channel setting for Claude Tag. While it's on in a Slack Connect channel, which your Slack workspace shares with another company, messages from your members that don't mention Claude reach it, and Claude may reply to some of them on its own. The other company's people are handled differently: outside the threads Claude is part of, their messages that don't mention Claude reach it only as context, not as requests.